Claude Haiku is Claude's fastest model family, built specifically for applications where response time is critical. It is optimized for speed and cost efficiency rather than for maximum intelligence. Haiku still shares Claude's core capabilities with Claude Opus and Claude Sonnet, including text generation, coding and image analysis, while Opus remains the family with the highest intelligence.